Claude Cowork helps at four stages of a year-end campaign in Claude Academy's nonprofit marketing tutorial. Claude builds a plan that fits an operations lead's five hours a week, then drafts the appeal in the organization's voice after checking a parent's consent to share a story. Before sending, it flags tax wording for an accountant and an impact number that it can't source. Afterward it produces a short board deck from the results.